**Q: Our integration touches several services, and we already have our own retry helpers. Won't Claude Code ignore them and write everything its own way?**

Anthropic describes the opposite. In "How to integrate APIs seamlessly" (October 27, 2025), it says that for integrations spanning multiple services or needing error handling across a codebase, Claude Code analyzes API specifications, creates typed clients that match your project's patterns, and implements retry mechanisms with your existing utilities. Claude Code is Anthropic's agentic terminal tool, and the article says it analyzes the entire codebase for this work. Anthropic's stated benefit is reduced initial integration time, because common failure modes are prevented during implementation rather than found in production.